**Setting up a webhook-triggered worker for Claude Managed Agents**

Claude Managed Agents (beta, header `managed-agents-2026-04-01`) can run a session's tool calls on your own infrastructure through a self-hosted worker, a process that claims work items from an environment's queue. A webhook-triggered worker stays idle until Anthropic calls an endpoint that you expose. The Python, TypeScript and Go SDKs support this pattern; the `ant` CLI does not. Four preparations come first.

1. **Subscribe.** In the Claude Console, define a webhook endpoint listening for `session.status_run_started`. Your handler starts the worker when that event arrives.

2. **Export credentials on the handler host.** The host needs `ANTHROPIC_ENVIRONMENT_ID`, `ANTHROPIC_ENVIRONMENT_KEY` and the webhook signing key, with which the handler verifies incoming payloads:

```bash
export ANTHROPIC_WEBHOOK_SIGNING_KEY="whsec_..."
```

3. **Create the working directory.** If the handler uses `/workspace`, make that directory on the handler host before starting the handler, and give the handler's user write access.

4. **Build the client.** In Python, the environment key is the auth token:

```python
import os
import anthropic

environment_key = os.environ["ANTHROPIC_ENVIRONMENT_KEY"]
environment_id = os.environ["ANTHROPIC_ENVIRONMENT_ID"]
client = anthropic.AsyncAnthropic(auth_token=environment_key)
```

Once triggered, the handler drains the queue and gives every claimed item to one SDK method: `handle_item()` in Python, `handleItem()` in TypeScript, `HandleItem()` in Go. That method fetches the skills, executes the tool calls, sends the results back and then returns.